**Q: Beginner question, sorry. The compiler says "ambiguous reference" (CS0104) on `Effort` and `Speed` in my Claude code. Did I install the Anthropic package twice or something?**

The installation isn't the cause. Look at the `using` lines instead. CS0104 appears when one file imports both `Anthropic.Models.Messages` and `Anthropic.Models.Beta.Messages`. In the Anthropic C# SDK (13.1.0), the beta namespace leaves several names unprefixed, including `MessageCreateParams`, `MessageCountTokensParams`, `Speed`, `Display` and `Effort`, and those names clash once both imports are in scope.

For a file that makes beta calls, the safest fix is a single import:

```csharp
using Anthropic.Models.Beta.Messages;
```

If that file also needs non-beta types, bring them in under an alias: `using NonBeta = Anthropic.Models.Messages;`.